**`claude-opus-5-6`, `claude-sonnet-5-6` and `schema_enforcement_failed` in the Anthropic Java SDK**

`claude-opus-5-6` and `claude-sonnet-5-6` are models that the Anthropic Java SDK added in version 3.26.0 on 2026-12-21. The same release brought the `schema_enforcement_failed` stop reason and thinking titles, which were marked beta. One day later, version 3.27.0 (2026-12-22) added `schema_enforcement_failed` to the beta `stop_details` types as well.